**Q: Can the thread list in Claude Managed Agents take more than one status at once, say running and idle together?**

Yes. When listing a session's threads in Claude Managed Agents (beta), add the `statuses[]` query parameter to the request and repeat it once per status you want. For running and idle threads together, the query string is:

```
?statuses[]=running&statuses[]=idle
```

For a single status, include the parameter once, as in `?statuses[]=running`. The filter is optional: a request without `statuses[]` returns threads of every status. A thread here means a session thread, the place where one agent of a multiagent session does its work.